**Briefing: Chromium inside the Claude Code sandbox on Linux**

Anthropic's Claude Code changelog carries an entry titled "Chromium can now run inside Claude Code's sandbox on Linux." The entry concerns the Claude Code CLI, the command-line form of the product, and it describes one new setting.

*What changed.* Claude Code's sandbox places restrictions on the commands that run inside it, which are called sandboxed commands. On Linux, those commands can now create user namespaces when `sandbox.allowNestedUserNamespaces` is set to `true` in Claude Code's `settings.json`.

*Why it matters.* User namespaces are something that tools like Chromium need in order to run. Once sandboxed commands are allowed to create them, Chromium can run inside the sandbox. Anthropic names the people who benefit as developers who test in a browser, since they can keep the sandbox on while they do that work.

*The warning attached to it.* According to Anthropic, code from a sandboxed command can end up running outside the sandbox while the setting is on. The changelog's instruction is direct: "don't rely on any of the sandbox's restrictions while it's on." That wording covers every restriction the sandbox applies. A Linux developer who enables the setting for browser tests therefore has a sandbox that is switched on but whose limits should not be counted on for as long as the value is `true`.